**Textbook passage: the watermark on each side of a Claude API call**

An API call has a request side and a response side, and Anthropic's text watermark, which is carried by the text that supported Claude models generate, asks different things of each.

The response side asks for nothing. The watermark contributes no additional tokens and no hidden characters, so parsing, storage and rendering code needs no special case. A reader notices no loss either, because meaning, quality and readability are the same as they would otherwise be.

The request side also needs no addition: output from a supported model is watermarked without any change to the request. There is one caveat, and it concerns what a request already contains. On Claude Opus 4.6, Claude Sonnet 4.6, Claude Opus 4.5, Claude Sonnet 4.5, Claude Haiku 4.5 and Claude Opus 3, the output might lack the watermark when the sampling parameter `temperature`, `top_p` or `top_k` has a non-default value. A developer who depends on the watermark with these models omits all three.

Verification effort therefore goes to the request. Consider a summarizer that calls Claude Opus 4.5 through a client library, which might set sampling parameters itself. The developer examines two places: the library's settings and the request body that it actually transmits. Any of the three parameters that the library sets is then removed. The code that consumes the summaries is left untouched.